Rafael inherits a half-built tool from a teammate who left. It shows a table of barrier rules from the company's Zoom account, but the "view", "edit" and "remove" links beside each row do nothing yet.

Each link maps to one method on a single path in the Zoom Accounts API. The Zoom plugin for Claude, in Anthropic's `knowledge-work-plugins` repository, lists that path in its Accounts reference under the Information Barriers tag:

```
GET    https://api.zoom.us/v2/information_barriers/policies/{policyId}
PATCH  https://api.zoom.us/v2/information_barriers/policies/{policyId}
DELETE https://api.zoom.us/v2/information_barriers/policies/{policyId}
```

`GET` retrieves an Information Barrier policy by ID (operation ID `InformationBarriersGet`). `PATCH` updates it (`InformationBarriersUpdate`). `DELETE` removes it (`InformationBarriersDelete`). Rafael passes each row's policy ID as `{policyId}`, and he checks the three operation pages on the Zoom API Hub, since scopes are defined per operation.